**Q: Same model for orchestrator and workers, or can I mix to save money?**

You can mix them. The Claude Cookbook's Python recipe "Orchestrator workers" (December 19, 2024) suggests considering Claude Opus for the orchestrator and Claude Haiku for the workers, as a way to optimize cost against quality.

The orchestrator is the central LLM that analyzes the task and decides which subtasks to create, and the workers are the LLMs that execute them. A run takes N+1 calls, so under this arrangement one call goes to Claude Opus and the remaining N go to Claude Haiku. The recipe offers this pairing as an option to consider when adapting the pattern to your use case, and the pattern doesn't require it.